**Can I control where the Claude Code chat shows up in VS Code? I'd like it to stay in view while I edit, though sometimes I think a tab would be nicer.**

Yes. The Claude Code VS Code extension offers two Command Palette commands for placing the chat panel:

* **Claude Code: Open in Side Bar** puts it in the side bar, which keeps it visible while you work.
* **Claude Code: Open in New Tab** starts a new conversation in a tab beside your files.

Running either command also sets the default, so Claude Code opens in that place from then on. For your main goal, run **Claude Code: Open in Side Bar**. If you later prefer tabs, run **Claude Code: Open in New Tab**, and the tab becomes the default location.